`retry-after` is a response header that can accompany a 429 error from the Claude API. Its value is a number of seconds, and the client should wait that long before sending the request again. Not every 429 means that a per-minute rate limit was exceeded: a sharp increase in usage can also cause one, through ramp limits, which cap how fast token usage on a model can grow. Each model has its own ramp limit, so heavy traffic should move between models gradually.